**Reading every page of federation issuers**

When an organization's federation issuers do not fit on one page, the Claude API hands back a cursor for continuing. Each response of `GET /v1/organizations/federation_issuers` (List Federation Issuers, beta) includes `next_page`, which holds either an opaque string or null. Copy the string into the next request, and repeat until the field comes back null, which marks the end of the results. The optional query parameter that receives the cursor is named `page`.